# Troubleshooting: 400 errors on images marked `"oversized_image": "error"` in the Claude Messages API

**Background.** An image content block can carry an optional `transformations` field that asks the Claude API to reject the request if that image would be resized:

```json
{
  "type": "image",
  "source": { "type": "base64", "media_type": "image/png", "data": "..." },
  "transformations": { "oversized_image": "error" }
}
```

Pipelines that resize images before upload use this "marked image" setting because a new image source, or a move to a model on another resolution tier, can otherwise bring back server-side resizing unnoticed.

**Symptom: the error names two sets of dimensions.**

```text
messages.0.content.0: image dimensions 1920x1080 exceed the maximum image size of a model named on this request and would be downsized to 1456x819; scale the image to at most 1456x819 or set the image's oversized_image setting to "downsize"
```

This is a 400 `invalid_request_error`. Scale the image to the reported target and send it again. The target is the biggest size at your aspect ratio that all models named on the request accept.

**Symptom: the same image passes on one request and fails on another.** Compare the models each request names, since all of their limits count. A 1920×1080 image fits the high-resolution tier, while a standard-tier model rejects it. In the server-side fallback beta, no mode serves a marked image resized.

**Symptom: the message has no `messages.0.content.0` style prefix.** The failing image came from a URL or file ID. Such images are checked after their bytes are fetched, and the message doesn't say which one failed. Positions appear only for embedded base64 images.

**Symptom: the message says the source dimensions could not be determined.** A marked image with undeterminable dimensions is refused instead of being passed to the model. This rejection has its own wording, separate from the resize message.